**Q: I'd argue BLAST is a big deal mainly because everyone uses it, not because it's indispensable. Would Anthropic's bio-research plugin see it that way?**

It would. The plugin's Optimization Function Selection skill uses BLAST as a technology development example and scores it on two axes. On the X-axis, how widely the tool is used, BLAST rates VERY HIGH, since virtually all molecular biologists use it. On the Y-axis, how critical it is, BLAST rates LOW-MEDIUM, described as "helpful but rarely essential". The skill concludes that extreme breadth of use gives enormous cumulative impact. For communicating that value, it suggests the framing "Enables rapid sequence comparison across all biological databases."